**Q: First time trying this. What actually goes into a prompt if I want Claude to sort posts into "okay" and "not okay"?**

Three things, following the basic approach in the Claude Cookbook recipe "Building a moderation filter with Claude" (published March 3, 2024):

1. The categories you want to filter for. The recipe uses "ALLOW" and "BLOCK" as its example pair.
2. Detailed descriptions or examples of what kind of content falls into each category. These are your guidelines.
3. The user-generated text to be classified, inserted into the same prompt.

The prompt then asks Claude to categorize that text according to the guidelines you supplied. Your "okay" maps to ALLOW and your "not okay" maps to BLOCK, and the descriptions under each heading tell Claude where you draw the line between them.